"Why does my admin key get a 403?" asks a platform engineer at a hotel chain, who is trying to pull one cloud Cowork conversation into an internal operations portal.

The Compliance API's remote session endpoints do not accept Admin API keys (`sk-ant-admin01-...`); a call made with one returns 403 Forbidden. The right credential is a Compliance Access Key that carries the `read:compliance_user_data` scope, and the endpoints are available only to Claude Enterprise organizations. That key and scope are the same ones used by the chat, file, and project endpoints, so an organization that already calls those needs nothing new.

With the key in place, the session ID goes in the path:

```bash
curl --fail-with-body -sS \
  "https://api.anthropic.com/v1/compliance/apps/sessions/remote/cse_01WpQrStUvXyZaBcDeFgHjK6/messages" \
  -H "x-api-key: $ANTHROPIC_COMPLIANCE_ACCESS_KEY" \
  -H "anthropic-version: 2026-10-21"
```

The response is that session's transcript. Coverage of some products is in beta.